Once each user interview has been analyzed on its own, five questions apply to the whole set. Which observations recur across participants? How many participants raised each theme? Do different user types follow different patterns? Where do participants disagree, given that such contradictions often reveal meaningful segments? What challenged prior assumptions? Claude is told to work through these as cross-interview analysis by Anthropic's synthesize-research skill, part of the product-management plugin on GitHub at anthropics/knowledge-work-plugins.